**Q: What stops the `k12-lesson-differentiation` skill from writing a plan that mentions an activity my students never actually get on paper?**

Check O6, artifact alignment, covers that. Anthropic's skill tells Claude to run all of its cross-checks and to make no document until every item passes. In the plan-to-tier direction, Claude is to list every task the teacher plan says students do: tier problems, the exit ticket, the anchor activity and anything assigned to early finishers. Each needs a printed student-facing block on at least one tier document, meaning a worksheet for the below, at or above group. The anchor activity must appear on all three, through `from_shared: anchor_activity`. A task that exists only as a description in the plan fails.